A developer of a bookkeeping assistant adds a "stop asking me" switch. To remove the approval requirement mid-session, she resends her server's config without its policy list, and the approval requests keep coming.

In the TypeScript Agent SDK, an in-process MCP server's `tools` list holds its per-tool permission policies (Agent SDK v0.3.301 and Claude Code v2.1.301 or later). When the config goes to `setMcpServers()`, that value has three possible effects. A list with entries replaces the current policies. An empty list clears every policy on the server. A config with no `tools` key keeps the current policies, which explains her result.

With `ledger` as the value returned by `createSdkMcpServer()`, the config that clears them is:

```typescript
const cleared = { ...ledger, tools: [] };
```

The change applies from Claude's next call to that server's tools. The call must also include her other in-process servers and any that `setMcpServers()` added earlier, or it disconnects them.